**I turned down a teammate's ask for more Claude usage, then my manager overruled me. Are we stuck?**

You have two ways forward. In the Claude Enterprise Spend Limits API, a `denied` spend limit increase request is terminal, so that particular request stays denied. A denial doesn't lock the member out, though. Only a `pending` request blocks a new one, which means your teammate can click **Request more usage** in claude.ai again right away, and you can approve the fresh request.

The other route skips the request entirely: an admin can raise the member's spend limit directly at any time, for example by setting a per-user override with `POST /v1/organizations/spend_limits`, which needs an Enterprise Admin API key with the `write:spend_limits` scope.